**Sonnet 5.6 can resume on Azure-hosted Foundry, so Opus 5.6 can too, right?**

No. On Microsoft Foundry (hosted on Azure), Claude Sonnet 5.6 is listed for Resumable Messages and Claude Opus 5.6 is not. Resumable Messages are a Messages API beta that continues a paused long response with a resumption token, and the Azure-hosted list has seven models: Claude Opus 5.5, Claude Opus 5, Claude Opus 4.8, Claude Sonnet 5.6, Claude Sonnet 5.5, Claude Sonnet 5 and Claude Haiku 5.5.

No Claude Fable or Claude Mythos model is on that list either. Microsoft Foundry (hosted on Anthropic) has a longer list, the same as the Claude API's, and it includes Claude Opus 5.6.